Moving a prompt from Claude Mythos 5.1 to Claude Fable 5.2 leaves its token count unchanged. The same holds for any pair among Claude Fable 5, Claude Fable 5.1, Claude Fable 5.2, Claude Mythos 5, Claude Mythos 5.1, and Claude Mythos 5.2. All six convert text into tokens in the same way, because each of them uses the tokenizer introduced with Claude Opus 4.7.